**Q: Our developers keep hitting "Auto mode couldn't check this action" in Claude Code when they go through our gateway. I was about to audit all our request headers. Good place to start?**

Start with the response instead. For the message `Auto mode couldn't check this action`, the first thing to examine is whether the gateway changes the `tool_use` IDs in the response, since auto mode's server-side checks need them passed through as they are. Take the first logged request that carried a `safeguards` field and compare the IDs in its response on both sides of the gateway. Test on Claude Code v2.1.345 or later, as earlier versions can miss a gateway that changes those IDs.